Partway through a handover, a new engineer on a property-management assistant is asked to finish storage setup for a landlord group. The notes from her predecessor don't say which cloud storage is in place, and her draft script would create a fresh workspace on every run.

Her company offers Enterprise Frontier Safeguards (EFS) to its customers on Claude Platform. When a platform sets up customer buckets for EFS, it can look up buckets, and it can reuse a linked workspace. She therefore starts with a bucket lookup and reuses the linked workspace if there is one.

She also records who holds the bucket. When her company holds it, her team reviews the landlord group's Safety Cases. When the landlord group holds its own bucket, it reviews its own Safety Cases, and her company can't respond to those, although it remains the customer's contact for them.